**`fast_mode_disabled_reason` (Claude Code v2.1.219 or later)**

`fast_mode_disabled_reason` is an optional field on `SDKResultMessage` in the TypeScript Agent SDK that says why fast mode isn't available right now. Its value is a code naming the check that blocked fast mode, which your interface can turn into an explanation without working out availability again. When nothing blocks fast mode, the field is absent. Absence doesn't guarantee fast speed, since a request may still run at standard speed. Claude Code v2.1.219 or later is required.